An indie board-game publisher keeps a setup guide for contractors who use `ant`, the Claude API's command-line tool. The guide needs updating for v2.0.0, and a helper script that searches the tool's output for `--api-key / ANTHROPIC_API_KEY` has stopped matching.

With `ant` v2.0.0, an API key has three routes: the `ANTHROPIC_API_KEY` environment variable, the `--api-key-stdin` flag, or `ant auth login`. An authentication token has two: `ANTHROPIC_AUTH_TOKEN` or `--auth-token-stdin`. The old `--api-key` and `--auth-token` flags are removed.

```bash
export ANTHROPIC_API_KEY="$KEY"
ant models list
```

The script fails because the labels changed. `ant auth status`, the first-run prompt of `ant apply`, and the note about multiple authentication sources now print just `ANTHROPIC_API_KEY` and `ANTHROPIC_AUTH_TOKEN`, without the `--api-key /` and `--auth-token /` prefixes. The script should match the variable name alone.